**Q: I always lose track of who I've thanked and who still needs a note about shipping. Can Review Replies for Etsy tell me which customers to message?**

That is the job of `buyer-follow-ups`, one of the skills in the Review Replies for Etsy plugin from the Claude marketplace. According to the plugin's listing, the skill shows which Etsy buyers are due a message and supplies the text ready to send. The listing gives three examples of such messages: a thank-you, a shipping note and a review request. The skill is meant for times when a seller wants to follow up on orders or thank buyers, so asking Claude who is due a thank-you fits its purpose.